Never customizing Claude to the team is the second adoption mistake that Kate Hostetler of Miro identified, the opposite of overbuilding. In Anthropic's Q&A about Claude Cowork, the Senior Product Marketing Manager said such teams use Claude "as a personal chatbot." They go without the shared skills, projects, scheduled tasks and artifacts that, in her account, make it powerful. As a consequence they only ever see a fraction of the value.